A backend developer built a Zoom chat integration that posts as a user, and it needed only two credentials. Now her team wants a bot version, and she assumes the same pair will be enough.

It won't be. The checklists in the Zoom plugin's `build-zoom-team-chat-app` skill ask for different sets. A Team Chat API integration, which sends messages as a real authenticated user through User OAuth (`authorization_code`), needs the Client ID and Client Secret. A Chatbot API app, which sends messages as the bot through Client Credentials (`client_credentials`), needs five values:

- Client ID
- Client Secret
- Bot JID
- Secret Token
- Account ID

She therefore has three more kinds of value to collect: the Bot JID, the Secret Token and the Account ID. The skill points to its `references/environment-variables.md` file for standardized `.env` keys and where to find each value.